When a paralegal at a law office moves to another department, her manager asks IT who depends on the citation-checking add-on she made herself and passed around. The developer's workaround so far has been a chat poll. The office is on Claude Enterprise, where the Plugins API has a shares resource that answers the question directly:

```
GET /v1/organizations/plugins/{plugin_id}/shares
```

The response shows who the member has shared their own plugin with. The call needs an Enterprise Admin API key, and as a `GET` it accepts the `read:plugins` scope.

This resource is read-only. That single `GET` is its only endpoint, so the developer can report on the recipients but cannot add or remove one through it. Access to plugins owned by the organization is a separate matter, managed through the installation settings endpoints.